Business outcomes, rather than token costs, should be the focus when technical decision makers calculate return on investment (ROI) for AI, the 2026 State of AI Agents Report suggests. Its evidence is a usage pattern: the tasks that cost the most were also the ones with the highest usage rates, as companies deployed where models were capable and automation produced real economic value. That pattern was a finding of Anthropic's 2025 Economic Index.